Every Monday, a gardening-supply shop's purchasing agent starts fresh, with no record of which suppliers shipped late the week before. The developer keeps notes in a text file and pastes them into each new session. The shop uses a self-hosted Claude Managed Agents server and runs its own workers, the processes that execute the agent's tools.

Agent memory in Managed Agents is the feature that keeps information across sessions, so it can replace the pasted notes. On a self-hosted Claude Managed Agents server it comes with one condition for teams in this position: workers that you run yourself need a writable `/mnt/memory` directory, just as memory stores in self-hosted sandboxes do. The developer gives each worker that directory, makes sure the worker can write to it, and then sets up memory as on the hosted service.